An application that displays Claude's reply as it streams in cannot get that behavior from batch processing. Requests in the Message Batches API run asynchronously and may not set `stream`. When converting such a call to a batch entry, drop that field, and also remove `speed` and `fallbacks` if they are present. A request with `max_tokens: 0` has no place in a batch, since that value is excluded too.